A solar installer's third internal assistant is about to start the way the first two did, with a pasted `while` block that calls Claude, inspects `stop_reason`, runs functions, appends results and goes around again.

The SDK tool runner, available under the beta namespace, performs that cycle itself. The developer defines each tool as a function, passes the list to the runner and retrieves the final message once the loop completes. In the Python SDK, `@beta_tool` makes a function runnable as a tool:

```python
import json
import anthropic
from anthropic import beta_tool

client = anthropic.Anthropic()

@beta_tool
def list_site_visits(date: str) -> str:
    """List site visits on a given date.

    Args:
        date: Date in YYYY-MM-DD format.
    """
    return json.dumps({"visits": [{"start": "14:00", "end": "15:00"}]})

final_message = client.beta.messages.tool_runner(
    model="claude-opus-5-6",
    max_tokens=1024,
    tools=[list_site_visits],
    messages=[{"role": "user", "content": "What visits are on March 30, 2026?"}],
).until_done()
```

Error wrapping, result formatting and conversation management are handled internally, so the pasted block can go.